**I updated `claude` in my terminal, so why is the desktop Code tab still on an older version?**

*I assumed Claude Desktop just calls the CLI I already have installed.*

That assumption is wrong for local sessions. In a local session, the Code tab of Claude Desktop uses a separate copy of Claude Code that the desktop app downloads and keeps updated itself. Its version can differ from the `claude` command in your terminal, and updates don't cross over in either direction: upgrading the CLI leaves the Code tab's copy alone, and upgrading Desktop leaves the CLI alone.

To get a newer Claude Code version for local Code tab sessions, update Claude Desktop and then start a new session. Typing `/status` in that new session shows the version in the **Claude Code** row.